**Reading what a project document says**

An IT administrator has the ID of a document in a Claude project and wants to read the words inside it, not just learn its name. The call for this in the Claude Compliance API is "Get project document content":

```
GET /v1/compliance/apps/projects/documents/{document_id}
```

It returns detailed information for one specific project document, and that information includes the text itself in a string field named `content`. The administrator replaces `{document_id}` with the document's ID and adds nothing after it. The ending matters: the sibling path that finishes in `/metadata` describes the same document but leaves out the content body. Alongside the text, the response carries the document's `id`, `filename`, `created_at` timestamp and `user`, which describes the creator.